**I'm fixing iOS request failures for my MCP App in Claude. Can I just allow `*.claudemcpcontent.com` everywhere, turn on credentials, and call it done?**

No. Allowing requests whose `Origin` matches `*.claudemcpcontent.com`, and returning a corresponding `Access-Control-Allow-Origin` header, is the right fix for iOS, but it can't be applied everywhere. The pattern isn't unique to your app. MCP Apps from other connectors match it as well, which lets them read your responses.

For that reason, leave `Access-Control-Allow-Credentials` out of your responses, and restrict the pattern to two cases:

- Public files.
- An API that requires a token, which your app adds to each request, and that returns `Cache-Control: no-store`.